The head of a marketing department faces a familiar tension. He wants campaign briefs produced the same approved way across several teams, yet his senior copywriters object to any tool setting that they cannot change.

Central provisioning of skills on the Claude Team and Enterprise plans speaks to both concerns. A skill is a repeatable workflow that Claude has been taught. When an admin provisions one from Admin Settings, it is on by default for all users, and each user can still toggle it off. According to Anthropic, this arrangement gives organizations consistent, approved workflows across teams while letting individual users customize their experience. For the department head, the default supplies the consistency, and the toggle leaves a copywriter free to turn the brief-writing skill off.